`rbac_group_id` appears on rows of the Claude API's Get Skill Usage response (Claude Enterprise plan, `read:analytics` scope) only when the request groups by it:

```
GET /v1/organizations/analytics/skills?group_by[]=rbac_group_id
```

It is a tagged RBAC group identifier of the form `rbac_group_...`, spelled as in the spend-limits API. When name resolution is available, `rbac_group_name` accompanies it with the group's display name. That name is null if the group was deleted or its name could not be resolved, so `rbac_group_id` remains the stable key.